**Q: Our security team wants to use Anthropic's Cyber Verification Program. One of our workspaces is on Legacy ZDR and another is on EFS. Does it matter which they pick?**

It does, since each one comes with a different condition. In the workspace on Enterprise Frontier Safeguards (EFS, in beta), the Cyber Verification Program is usable, but only on some platforms. Confirm that the platform where you run Claude is among them.

In the workspace on Legacy ZDR (Zero Data Retention), you need a data retention exemption, and that exemption has to cover the Cyber Verification Program. So the question to settle for EFS is the platform, and the question for Legacy ZDR is whether your organization holds an exemption covering the program.